**Worked example: turning transaction tags into a minimal rule table**

Suppose an organization on the Tres Finance platform has transactions tagged SWAP, BRIDGE and INTERNAL TRANSFER, some deposit tags, some expense tags, and a few partner revenue tags with under 50 transactions each. Here is how the tres-erp-rule-suggestions skill, from the TRES Finance plugin for Claude Code, has Claude handle them.

**Asking by group.** In the income/expense part of Step 4, Claude asks about tags in groups:

- "These deposit tags — each maps to its product liability account?"
- "These clearing tags (SWAP, BRIDGE, INTERNAL TRANSFER) — all to Swap Clearing?"
- "These expense tags — I see matching accounts in the CoA, confirm?"

CoA is the chart of accounts. Any tag with no obvious account match is flagged so the user can clarify it.

**Consolidating.** Assume the user says yes to each question. Step 5 begins only after the whole architecture is agreed, and it groups tags by target account, not by purpose. Because SWAP, BRIDGE and INTERNAL TRANSFER all point to Swap Clearing, they become one rule with three tags. Deposit tags that map to different liability accounts do not share a target, so that principle does not merge them. The partner revenue tags fall below 50 transactions, so Claude suggests grouping them into a generic catch-all income account, unless the user wants dedicated rules.

**Presenting.** The proposal is a table with four columns: #, Rule Name, Conditions and Accounts. The skill says to show the most consolidated, minimal rule set first. In Step 6, Claude presents the final table and iterates with the user until it is approved.